**I'm an organization owner. Can I make an audit key for all our orgs?**

*I want an Enterprise Admin API key with `read:org_audit` that covers every linked Claude Enterprise organization under our parent.*

Two limits stand in the way. First, creating a key with `read:org_audit`, the read-only scope for security audits, is reserved for the primary owner. As an organization owner you can select only Compliance API scopes, and only on a key for your own organization, so you need to ask the primary owner for this one.

Second, a new key with `read:org_audit` reaches just one organization: the one it's created in. It doesn't extend to the other linked organizations under the same parent, even though the primary owner is the one creating it.